`production_output` is a tab in the consolidated dataset that `data-consolidate` emits in the claude-for-manufacturing plugin. Its grain, meaning what one row stands for, is one work order per shift per production day. The fields are qty good, qty scrap, shift and production day, and the tab joins on production work order and part. Two rows at the same grain are a duplicate key, which is mismatch class 8. The same work order appearing on another shift is not a duplicate.